**Checking How Claude participates and saved instructions**

**How Claude participates**, shown on a Slack channel's Configure page, confirms the channel's current reply setting for Claude Tag. Instructions that Claude saved about replying are checked differently, by asking Claude in the channel:

```text
@Claude what do you remember about responding in this channel?
```

Use the page to verify the setting and the question to verify a remembered instruction.